`model: "sonnet"` is the model setting that the Meeting Request Extractor listener passes to `context.callAgent`, the method that listeners in the Claude Agent SDK email agent demo use to prompt Claude. A listener is a TypeScript script that reacts to an event, here an incoming email. The `model` option is optional and defaults to haiku, so this example overrides it, and a code comment records the reason for the choice.

```typescript
model: "sonnet" // Better understanding for extraction
```